Moving from a single request to an ongoing conversation changes which beta flag Claude's MCP connector, the feature for calling remote MCP server tools, should carry. A conversation needs the server's tool list pinned. On the Claude API and Claude Models on Google Cloud (Anthropic managed), pinning comes from a newer flag sent instead of `mcp-client-2025-11-20`, on the first request and on every later one. In the Python SDK that flag is passed as:

```python
betas=["mcp-client-2026-09-15"]
```